**Decision Guide: What to Ask the Function Health Connector, and What to Take to a Physician**

Function is a lab-testing service with 160+ tests per year, covering heart, hormones, thyroid, liver, kidneys, toxins, nutrients, inflammation, autoimmunity, immunity and more, in order to monitor 1,000+ diseases and help uncover possible causes of unexplained symptoms. Its Function Health connector lets members ask about those results in Claude. It is open to Claude Pro, Max, and Ultra users in the United States.

Match your need to a prompt:

| Your goal | What to ask Claude |
|---|---|
| See the overall picture | "Summarize my overall Function lab results" |
| Choose where to focus | "Which health categories are most out of range in my labs?" |
| Look over nutrition guidance | "Show me my nutrition plan." |
| Get an answer about one health area | "How's my heart health?" |
| Compare results over time | "How have my lab results changed since my last Function test?" |

**If you want a diagnosis, medical advice, or a treatment recommendation,** the connector is the wrong tool. Claude's role with the Function integration is to help you understand your healthcare journey and take ownership of it. Always consult your physician for medical decisions.

**If model training affects your choice to connect,** note that chats using the Function integration are not used to train Anthropic's models.